Running the Claude API's newer web tools under Zero Data Retention (ZDR) takes one change to the tool definition. Web search and web fetch versions from `_20260209` onward filter results dynamically by running code internally, and that step has to be switched off for ZDR use. Restricting the tool to direct calls skips the code execution, and the field that does so is `allowed_callers`, set to a list holding only `"direct"`:

```json
{"type": "web_search_20260209", "name": "web_search", "allowed_callers": ["direct"]}
```